What should a function named `end_no_retention(client)` actually do? A developer at a fitness-program builder is writing it and has wired it solely to a nightly status check.

On Claude Platform, stopping zero data retention (ZDR) for an end customer means moving that customer's requests for models under the platform's ZDR terms to 30-day retention. That move is the function's job.

It needs two triggers. The first is a bad result in `programs.efs.status`, the field ZDR shares with Enterprise Frontier Safeguards (EFS): `rejected`, `pending` after `active`, or `active` with `data_retention_exemption` staying `inactive` for more than a few minutes. The second is an instruction from Anthropic. The status doesn't show every refusal, so staff need a way to run the function whenever Anthropic tells the platform to stop, even if the status looks fine. Removing the mark is a separate action, required for `rejected`.